**Image count limits for Claude vision**

The image count limit for Claude vision depends on where the images are sent. A Claude API request can include up to 600 images, or 100 for models with a 200k-token context window. On claude.ai, the maximum is 20 images for each turn. An API request with more than 20 images also falls under a lower per-image dimension limit, which applies to every image in that request. Request size limits can be reached before the image count is.